HIPAA readiness, when turned on for an organization, makes that organization unable to get Enterprise Frontier Safeguards (EFS), which is in beta. A Business Associate Agreement (BAA) with Anthropic works differently. On Claude Models on Google Cloud (Anthropic managed), having a BAA doesn't by itself keep you from EFS. On two other platforms, a BAA does rule EFS out.